# How Claude for M365 errors map to the request path

Claude for M365, the set of Claude add-ins for Excel, PowerPoint, Word and Outlook, can run through a third-party platform in place of individual Claude accounts. The platform is Amazon Bedrock, Google Cloud Vertex AI, Microsoft Foundry, or an LLM gateway, which is a service such as LiteLLM that routes requests to the organization's chosen provider. On these connections, each error points to a different part of the request.

**Reaching the endpoint.** "Connection refused" or a network error means the user's network cannot reach the gateway URL or cloud endpoint. The URL may be wrong, the service may be down, a firewall or VPN may be blocking it, or a domain on the add-in's network allowlist may not be allowed.

**Finding the path.** A 404 Not found means the expected API path could not be reached. A gateway's URL field takes the base URL, such as `https://litellm.example.com:4000`, with no `/v1/messages` on the end.

**Proving identity.** An invalid or expired auth token produces 401 Unauthorized, "Authentication failed", or "Invalid authentication token". Gateway users confirm their token with the IT team.

**Holding permission.** With 403 Forbidden or "Access denied", the token is valid but lacks rights. Bedrock's IAM role needs `bedrock:InvokeModel` permissions. On Vertex AI, the user's Google account needs the Vertex AI User role on the project. On a gateway, the IT admin checks the token's scope, including which models it may call.

**Accepting the request.** A 400, or "Something went wrong with your request", is a rejection by the gateway or provider, and their logs carry more detail.

**Processing it.** A 500 or another server error is an internal failure at the gateway or provider. Look in the gateway logs for upstream provider errors, retry, and contact the IT admin if it persists.